A trainer is rehearsing a walkthrough with the bundled example case and notices that the provider lookup never runs, although the diagnosis and policy lookups do. He wonders whether a connector has failed.

Nothing has failed. In the `prior-auth-review-skill` from Anthropic's anthropics/healthcare repository, the sample files contain a demo NPI, `1234567890`, and a sample member ID, `1EG4-TE5-MK72`. That combination triggers demo mode, which skips the NPI MCP lookup (provider verification) for this specific sample provider only.

The exception is narrow. ICD-10 validation of diagnosis codes and the CMS Coverage policy search execute normally during the demo, so his audience will still see those calls. The sample files load when he picks option (B) at the input prompt, which reads them from `assets/sample/`.